Sometimes a Claude API call fails for reasons that lie with the service. If the API is temporarily overloaded, the response is HTTP 529 with the type `overloaded_error`. If Anthropic's service has an issue, the response is HTTP 500 with the type `api_error`. A monitoring dashboard can count the two separately because the codes and types differ, while retry logic can accept both, since each one is retryable.